Async calls and ordinary calls, the two ways a custom tool call can go on the Claude Messages API, are told apart by how many results they receive. The ordinary call receives a single result, and the conversation is halted until it comes. The async call receives more than one, which lets the conversation continue while the tool is still at work. Async tools are available on select models, such as Claude Opus 5.